Anthropic's Small Business plugin includes a build-connector skill that states flatly: "There is no direct-API build path." Even if a tool offers a clean, documented REST API, the skill tells Claude not to hand-build a connector against it. Such code would become the business's to maintain, including token plumbing, rate limits and silent vendor changes, and nobody at the business will maintain it. When the Claude connector directory has nothing for the tool, the skill names Zapier as the build path.